**No diagnosis header arrived: was any thinking lost?**

Possibly, because a missing header settles nothing. The Claude API's diagnosis header for preserved thinking (earlier `thinking` blocks replayed in later requests) is best-effort and unpublished, so a pipeline that reads only headers overlooks every drop whose header failed to show up. The dependable answer sits in the body, under `input_transformations`. That field requires the `thinking-binding-controls-2026-08-01` beta; without it, drops are silent and a quiet response is no evidence of a clean history.